`claude plugin validate` gained a new report in Claude Code 2.1.290: every hook that a mod registers at a gating site is listed, together with whether that hook has a `.catch`. When the command runs with `--json`, this list appears as `gatingHooks`.

```bash
claude plugin validate --json
```

The same version added two types to the plugin hooks typings, `ThemeKey` and `Color`, so that an editor lists the theme colors a mod's drawing can name.